Staff turnover at a customer doesn't break customer-paid Claude API usage. If the person who approved a vendor's app leaves the company, the tie between that company's Claude organization and its user profile (the vendor's record for the customer) remains, since the organization owns it. The Linked billing beta on Claude Platform names this tie a connection, and it's created when the customer links.